`allowed_domains` and `blocked_domains` restrict web search and web fetch in Claude Managed Agents. These two settings have rules for how they are used, and there are validation errors associated with them. They are not the only controls that matter in a session: `allowed_hosts` applies there too, and so do the web settings that the organization has in the Console.